**Q: Two problems with Claude Approvals classifiers: on one PR the line never shows a result, and on another my classifier isn't listed at all. What should I check?**

These have separate fixes.

For the line with no result, wait until the run's time limit is up. A run can take up to 10 minutes unless `def.yml` sets a longer limit. Then have someone approve the pull request or request changes, which makes Approvals evaluate it again.

For the missing line, open `.claude/approvals.yml` and find the rule that names the classifier. Check that the rule has a `verdict`, and that its `paths` match the file that the pull request changed.

Claude Approvals is in public beta for organizations on Team and Enterprise plans.